A team that needs an Amazon S3 bucket for Enterprise Frontier Safeguards (EFS) retained data, transcripts and review files can build it with Terraform, along with its KMS encryption key and Anthropic's seven IAM roles. Only the version supplied by the Claude Console should be applied. The published version is for reviewing the policies, and it carries a stand-in value instead of Anthropic's real AWS organization ID:

```hcl
anthropic_aws_organization_id = "o-xxxxxxxxxx"
```

The file in question is named `customer-bucket-setup.tf`.